Game masters in a tabletop role-playing app can either shelve a finished campaign or erase it. The developer wired both buttons to one confirmation message that waits for the same event, and the erase button's message never shows.

Each campaign is a session in Claude Managed Agents (beta), where the two actions produce different events. Archiving a session produces `session.status_terminated`. Deleting a session produces `session.deleted`, which is the event that the erase button should wait for.

`session.deleted` ends any active event stream, and the session emits no further events, so the app should stop listening once it arrives.

The shelve button needs care too. `session.status_terminated` is also sent when a session ends because of an unrecoverable error. Before showing "campaign shelved," the app should check that it actually requested the archive.